Sending messages, reading chat history, checking privileges and transferring files in the Zoom Video SDK for Web all go through one object, the chat client. An app obtains that object once it has joined the session, by asking the main client for it. In the chat example of the Zoom plugin for Claude, the call that does this is `client.getChatClient()`.

```javascript
const chatClient = client.getChatClient();
await chatClient.sendToAll('Hello everyone!');
```